Hana, a backend engineer at an online tutoring marketplace, is staring at a request that Zoom posted to her server. She wants to confirm that it is authentic and is not sure which parts of the request to read.

The `setup-zoom-webhooks` skill in the partner-built Zoom plugin for Claude (repository anthropics/knowledge-work-plugins) shows that a Zoom webhook request carries two headers for this. The signature is in `x-zm-signature` and the timestamp is in `x-zm-request-timestamp`. Its Express.js example reads them like this:

```javascript
const signature = req.headers['x-zm-signature'];
const timestamp = req.headers['x-zm-request-timestamp'];
```

Hana needs both values. The timestamp goes into the string that gets hashed, in the form `v0:{timestamp}:{body}`, and the signature is the value that her computed hash is compared against. With either header ignored, the check cannot be completed.